A marketing agency invites freelancers into some of its Slack channels as guests. The operations manager asks how to decide what Claude does while one of them is present.

In the Anthropic Terraform provider, the `anthropic_beta_claude_tag_slack_workspace` resource has `settings.guest_policy` for this. It sets what Claude does in a channel while a Slack guest is in it, and it has three optional nested attributes: `allow`, `channel_only` and `restrict`. Null clears the policy.

Leaving it out carries a warning. The first apply clears a stored `guest_policy` that `settings` omits, without listing it in the plan, and clearing a policy of `restrict` can let Claude answer in the workspace's channels while a guest is in them. The API can also refuse to clear it, failing the apply with nothing changed. The manager imports the workspace, runs a plan, and adds the stored policy to `settings`.